Anthropic's Terraform provider for Claude Platform had different coverage on different cloud platforms when its beta launched on December 3, 2026. On Claude Platform on AWS and on Claude Models on Google Cloud (Anthropic managed), it could manage many of the organization and Claude Managed Agents resources that it supports, which is not a promise of all of them. On Claude Managed Agents on Amazon Bedrock, the list consisted of agents, memory stores, and memories.